**Worked example: a cited answer about museum opening hours, in Go**

A museum's website has a help box. When a visitor types a question, the site's backend searches its own pages, picks the best passage and asks Claude Opus 5.6 (`claude-opus-5-6`) to answer from it. This pattern is called retrieval-augmented generation, or RAG, and the Claude API supports it with citations through `search_result` content blocks, which carry text that the developer retrieved.

Suppose the visitor asks about Monday opening and the search finds one sentence. With the Anthropic Go SDK, the passage and the question travel together as two blocks of a single user message:

```go
client := anthropic.NewClient()

response, err := client.Messages.New(context.Background(), anthropic.MessageNewParams{
    Model:     "claude-opus-5-6",
    MaxTokens: 16000,
    Messages: []anthropic.MessageParam{
        anthropic.NewUserMessage(
            anthropic.ContentBlockParamUnion{OfSearchResult: &anthropic.SearchResultBlockParam{
                Source:    "https://museum.example.com/visit",
                Title:     "Opening hours",
                Content:   []anthropic.TextBlockParam{{Text: "The museum is closed on Mondays."}},
                Citations: anthropic.CitationsConfigParam{Enabled: anthropic.Bool(true)},
            }},
            anthropic.NewTextBlock("Can I visit on Monday?"),
        ),
    },
})
if err != nil {
    log.Fatal(err)
}

for _, block := range response.Content {
    switch variant := block.AsAny().(type) {
    case anthropic.TextBlock:
        fmt.Println(variant.Text)
        fmt.Println(variant.Citations)
    }
}
```

The first argument to `anthropic.NewUserMessage` is the search result, and the second is the visitor's question, made with `anthropic.NewTextBlock`. One line in the first argument requests citations: the `Citations` field of `anthropic.SearchResultBlockParam` is given an `anthropic.CitationsConfigParam` whose `Enabled` is `anthropic.Bool(true)`.

The loop at the end handles the reply. It converts each response block with `AsAny()` and matches `anthropic.TextBlock`. The answer itself is in `Text`, and the cited text sits beside it in that block's `Citations` field. Because the field belongs to each text block, the backend reads it inside the loop, next to the words of the answer.